Anyone who wants an AI assistant to control Resolume Arena in real time, working from natural-language requests, needs Arena at version 7.26 or later; the listing writes this condition as "Requires Resolume Arena 7.26+". The plugin that provides this control is Resolume's official MCP server. It is listed in the Claude marketplace on claude.com under the name Resolume Arena MCP Server.